**Append-only conversation history on Claude Fable 5.1**

Append-only history means that new entries go on the end of the `messages` array while earlier turns stay exactly as they were. On Claude Fable 5.1 it is the remedy for two situations: requests that fail with `bound to a different conversation`, and a harness (the code that runs the agent loop) that edits earlier turns between requests. Deleting or rewriting an earlier entry counts as an edit, and it invalidates the thinking blocks that came after that entry. Each assistant turn should go back exactly as returned.